Boris Cherny, Head of Claude Code at Anthropic, was scheduled to lead a community general session from 09:30AM to 09:45AM Pacific Time on May 7, 2026. Later slots that day held workshops run by Anthropic staff, including "How we Claude Code," "Ship your first Managed Agent" and "Agents that remember." These sessions were on the agenda of Code with Claude: Extended San Francisco.